# Walkthrough: a Python function that repairs adjacent async results

When two `tool_result` blocks for the same async tool call have no Claude response between them, the Claude Messages API answers with the 400 error `each tool_use must have a single result`. This Python function takes the pair as plain dictionaries whose `content` is a list of blocks.

```python
def repair(older, newer, older_is_first):
    """Return (block_to_keep, held_output, dropped_output)."""
    if older.get("status") != "running":
        return older, None, newer["content"]
    if older_is_first:
        if newer.get("status") == "running":
            return older, newer["content"], None
        return newer, None, None
    merged = dict(newer)
    merged["content"] = older["content"] + newer["content"]
    return merged, None, None
```

The first branch covers an older result that is final, which includes one with no `status`. The call is over, so the newer result is dropped.

The second branch handles the call's first running result (`status: "running"`). A newer result that is also running gets removed, and the caller sends `held_output` after Claude's next response. A newer result that is final replaces both.

The remaining case is a progress update, meaning a running result that came after the first one. Copying `newer` keeps its `status`, and the joined lists carry both outputs in a single block. If that status is `"failed"`, the merged `content` must be text only.

Treat the two extra return values differently. Held output still goes out as a result of the same call. Dropped output never reaches Claude through that call, so if Claude needs it, store it and return it from a later tool call, such as one to a tool that reports the work's status.